**Does every SDK need `type: "json_schema"`?**

*My Ruby code for Claude structured outputs sets `type: "json_schema"`. I'm rewriting it in PHP and Rust, and I assume I have to pass that type there too.*

You give those two calls only the schema. For a raw JSON schema, which defines the shape Claude's response must follow, the Ruby SDK uses a plain format hash that spells out the type. PHP's `JSONOutputFormat::with()` and Rust's `JsonOutputFormat::new()` receive the schema alone. In each snippet below, the schema variable holds your JSON schema.

Ruby:

```ruby
output_config: { format: { type: "json_schema", schema: schema } }
```

PHP:

```php
outputConfig: OutputConfig::with(format: JSONOutputFormat::with(schema: $schema)),
```

Rust:

```rust
let format = JsonOutputFormat::new(schema);
```

The `type` inside the schema itself, such as `"object"`, is a separate key and appears in all three languages.